**A teammate's `tool_addition` block defined a custom tool called `wait`, and it clobbered the async wait tool. How do we undo that?**

In the Claude Messages API, rename the custom tool in every block that defines it and in its earlier calls in `messages`. If Claude never called it, you can remove the block instead. Until you do either, a later reference to `wait` doesn't restore the wait tool.

If a `tool_removal` block also withdrew the wait tool, add it back too. On a message thread, replay the conversation in a new create request.

This fix edits a `system` message. If you already sent that message, the edit invalidates the prompt cache from that point on and can fail the prefix check for later thinking blocks.